Late on a Friday, Kofi, a solo developer, realizes that he created a test Skill on the Claude API by mistake. He has a terminal open and an API key in an environment variable, and he does not want to write a program for a one-time removal.

A single curl command against the Delete Skill endpoint is enough. With the Skill's identifier in `SKILL_ID` and the key in `ANTHROPIC_API_KEY`, he runs:

```bash
curl https://api.anthropic.com/v1/skills/$SKILL_ID \
    -X DELETE \
    -H 'anthropic-version: 2026-10-21' \
    -H "Authorization: Bearer $ANTHROPIC_API_KEY"
```

The `-X DELETE` option sets the HTTP method, the `anthropic-version` header carries `2026-10-21`, and the key travels as a bearer token in the `Authorization` header. A 200 response with `"type": "skill_deleted"` confirms the deletion. This command targets `api.anthropic.com`; Claude Platform on AWS, Google Cloud (Anthropic managed) and Microsoft Foundry use different URLs and credentials.